Claude Platform on AWS is the offering through which AWS customers can use the full Claude Platform by way of AWS. Anthropic announced in its changelog that the offering had become generally available. The changelog entry was titled "Claude Platform on AWS is now generally available" and listed the account type as API.